A project coordinator at an architecture studio keeps notes in Notion, while the sales staff work in Salesforce. She has been asked to check whether the studio's everyday software has something that works with Claude, and how wide the choice is.

She can check in the Claude Marketplace, where customers add connectors and plugins. When Anthropic announced the marketplace on September 23, 2026, more than 2,000 connectors and plugins were available. The names Anthropic gave as examples were Atlassian, Google, Microsoft, Notion and Salesforce, so both of her studio's tools were among them.

The figure of more than 2,000 describes what was on offer as of that announcement. Builders create these connectors and plugins using the Model Context Protocol (MCP) and Agent Skills, which Anthropic describes as open standards that it pioneered.